The agent's answer normally comes after a workflow run has finished, not at the moment it finishes. In Claude Managed Agents (beta), a run executes a program the agent wrote, and a successful one first announces its name and phases (`workflow_run.created`), then begins work (`workflow_run.status_running`). While it works, phase events mark each phase, and every new thread is announced by `session.thread_created` with the run's `workflow_run_id`. Its end is `workflow_run.status_ended` with `result: {"type": "completed"}`. The agent then replies, and the session signals this with `session.status_idle` and the stop reason `end_turn`.